**The mechanism behind five credential rules of the Anthropic Terraform provider**

Several rules for the beta `anthropics/anthropic` provider on the Claude API follow from how Terraform and the provider work.

**Apply connects twice.** Where the API accepts an identity token a single time, which is the default on GitHub Actions, the second connection cannot reuse it. `ANTHROPIC_FEDERATION_RULE_ID` and its companion federation variables fail for this reason. A Workload Identity Federation profile, chosen through `ANTHROPIC_PROFILE`, saves the access token so that the second connection has it.

**Saved plans hold what the block holds.** A key or token placed in `provider "anthropic"` would be written into a saved plan, so secrets stay out of the block. An API key is in any case the fallback, used when neither a federation profile (pipeline) nor `ant auth login` (terminal) works.

**Exported secrets outrank profiles.** `ANTHROPIC_API_KEY` or `ANTHROPIC_AUTH_TOKEN` in the environment beats every profile and gives no notice. Only a `profile` argument in the block prevents it.

**A base URL decides where a token goes.** If `ANTHROPIC_BASE_URL` names a proxy or gateway, the provider can deliver an `org:admin` token to it; prefixing each Terraform command with `env -u ANTHROPIC_BASE_URL` avoids that. An existing profile also retains the base URL from its first login, which is why an admin login is followed by `ant profile set base_url https://api.anthropic.com --profile admin`.

**Unseen differs from deleted.** Service account and federation resources are invisible to a login or federation profile without `org:admin`. A plan, apply or destroy that reaches them returns an error and leaves state intact. Do not answer with `terraform state rm`. Supply `org:admin` to the block that manages them and plan again; resources that no longer exist are then proposed for creation.